**Do deleted Artifacts show up in the Compliance API listing?**

*I assumed a compliance endpoint would return everything that ever existed, with some kind of deleted flag. An Artifact from last quarter's export has disappeared from today's run.*

That assumption doesn't hold for this endpoint. `GET /v1/compliance/apps/code/artifacts`, the List Code Artifacts call in the Claude Compliance API, leaves out three groups entirely:

- Artifacts that were permanently deleted.
- Artifacts that were removed by data retention.
- Artifacts owned by a child organization that has since been deleted.

None of them appear in the `data` array. If your missing Artifact falls into one of those groups, its absence is expected. Before concluding that, confirm that your run followed `next_page` until it was absent, because stopping early also drops items.